**When an interview points to a document nobody has seen**

Suppose an interviewee refers to a meeting, yet the documents reviewed so far include no calendar invite for it. Nothing is in hand to surface, so the missing item goes on record as an evidentiary gap. The same handling applies to any document type that earlier accounts brought up and that the document set still lacks. This rule is the seventh pull criterion in the internal-investigation skill, which ships in the employment-legal plugin of Anthropic's claude-for-legal GitHub repository.